**Checkout.com MCP: docs lookup from the editor, yes?**

Yes. The Checkout.com MCP is the set of tools offered through the Checkout.com plugin in the Claude marketplace, and its listing says you can find information directly from your code editor. It names four activities under the heading "FIND INFORMATION": searching through the docs, browsing API schemas, reading integration guides and troubleshooting issues. Among the plugin's listed tools are `developer-documentation___docs_search`, `developer-documentation___docs_fetch`, `developer-documentation___get_schema` and `developer-documentation___support_search`, all in its developer documentation group.